A platform engineer named Hana has built a GitHub App by hand on her studio's self-hosted GitHub, because the one-click route to Claude Code was blocked. Before she sits down with the organization's Owner, she wants a checklist of values to bring.

The **Add manually** form, which connects GitHub Enterprise Server (GHES) to Claude Code on Team and Enterprise plans, asks for these:

- a display name for the connection
- the GHES hostname, plus a port if needed (the port is optional)
- the app's ID
- its client ID and client secret
- its webhook secret
- its private key

Two further entries are optional: a custom CA certificate and read replica hostnames. Hana's instance uses a certificate from the studio's internal certificate authority, so she brings that CA certificate along with the app's values.